**Data sources in the ad-manager skill**

Anthropic's Small Business plugin, published in the anthropics/knowledge-work-plugins GitHub repository, includes a skill called ad-manager. Its data sources reference covers three subjects: where ad performance numbers come from, how to get them when no connector exists, and how to reconcile what an ad platform reports with what the business's CRM (its customer relationship management system) records.

The connected tools play different roles. TikTok Ads is the native connected path, reached through the TikTok MCP. It supplies spend, impressions, clicks, results and cost per result, each at campaign, ad group and ad level. Canva is available for a separate job, which is generating creative assets from a written brief.

Google Ads has no native connector. The skill reaches it through a Zapier connection built with `build-connector`, and that connection is offered once, when the owner runs ads there. The data available this way is whatever the connected Zapier actions expose. An owner with no such connection can still supply a CSV export.

The remaining sources describe the business's own records. HubSpot is rated optional but high value, because its leads by source and deals closed by source serve as the truth check on platform claims. QuickBooks, Shopify and Square are optional, and what the skill pulls from them is the revenue actually collected in the period.